`legal-clinic/references/plausibility-bands/IL.md` is a file in Anthropic's claude-for-legal GitHub repository, part of the Claude for Law School Clinics plugin. It is a placeholder structure for Illinois plausibility bands, meaning the typical time ranges for each kind of legal deadline. The file describes itself as "a starting structure" and tells the clinic's supervisor to fill in the typical ranges and citations before relying on the `/legal-clinic:deadlines` plausibility checks for Illinois matters.